To prepare for his week, a sales engineer named Rafael had been copying calendar invites, chat messages and shared documents into Claude by hand, one meeting at a time. It worked, but the copying took longer than the prep itself, and he often missed a thread.

In Claude Cowork, connectors let Claude work directly with his systems, and Claude is more powerful that way. For week-ahead prep, Rafael adds a connector for each tool he wants Claude to use, for example his calendar, Slack, Gmail and Drive. He controls the permissions and access. With those connectors in place, he can ask Claude to look at next week's calendar and pull the related Slack threads and attached docs for each meeting, without pasting any of it in himself.